To see which members of a Claude Enterprise organization are waiting on a higher spend limit, list their increase requests filtered to `pending`. The `status[]` filter also takes `approved` and `denied`, `actor_ids[]` is a second filter, and the newest requests appear first. The Spend Limits API endpoint is `GET /v1/organizations/spend_limit_increase_requests`, open only to Claude Enterprise organizations through an Enterprise Admin API key with the `read:spend_limits` scope. In Python it is a beta method:

```python
client = anthropic.Anthropic()

pending = client.beta.organization.spend_limits.increase_requests.list(
    status=["pending"], limit=50
)
for request in pending:
    print(request.id, request.status)
```